`workflow_run_id` identifies a workflow run (an execution of an agent-written multi-agent program) in Claude Managed Agents (beta) events. In Python, add it to a map on `workflow_run.created` and pop it on `workflow_run.status_ended`, where `event.result.type` gives the outcome. Phase names come from `event.phases`; key them by run ID and `phase.id`, and fall back to the ID when the lookup misses. Here `stream` is the session's open event stream.

```python
open_runs: dict[str, str] = {}
phase_names: dict[tuple[str, str], str] = {}

for event in stream:
    match event.type:
        case "workflow_run.created":
            open_runs[event.workflow_run_id] = event.name
            for phase in event.phases:
                phase_names[event.workflow_run_id, phase.id] = phase.name
        case "workflow_run.phase_started":
            phase_id = event.workflow_run_phase_id
            print(phase_names.get((event.workflow_run_id, phase_id), phase_id))
        case "workflow_run.status_ended":
            name = open_runs.pop(event.workflow_run_id, event.workflow_run_id)
            print(name, event.result.type)
```